User profiles betas, namely `user-profiles-2026-09-04` and any earlier one, change what the Claude API returns for user profiles, the records that represent your end customers. A request that lists one of them in its `anthropic-beta` header gets a response without `enforcement_status` and `enforcement_actions`, the two fields that report Anthropic's restrictions and bans. The same header makes the `enforcement_status[]` list filter fail with a `400`. Take the user profiles beta out of the header, and leave every other beta where it is.